**How to tell whether a line in anthropic-sdk-rust is generated**

Most of the anthropics/anthropic-sdk-rust repository, home of Anthropic's Rust SDK for the Claude API, is generated from the OpenAPI spec, with hand-written code on top. Generated files have no marker comment, and many of them contain hand-written methods, imports and whole blocks, so a path does not reveal who owns a line. The repository's CLAUDE.md gives a procedure to run before changing one.

1. Find the latest generator commit. Such a commit carries a `Stainless-Generated-From: <sha>` trailer, and a hand-written commit has none. The SHA is the generator's own output for that commit, free of hand-written code.
2. Fetch that SHA.
3. Diff the file against it.

```
git log -1 --grep='^Stainless-Generated-From: ' --format='%(trailers:key=Stainless-Generated-From,valueonly)'
git fetch origin <sha>
git diff <sha> -- <path>
```

Lines that show up only on your side are hand-written.

4. Weigh the risk of a conflict. New generator output is merged with hand edits, so an edit to a generated file survives regeneration but can conflict with it. Changing what the generator writes, such as a method's parameters or how it builds the request, is likely to conflict the next time the spec changes. A new file, method or block is usually fine, even a large one. During a conflict with a codegen push, leave out any code that the generator removed.
5. Remember what else the generator writes: `REVIEW.md`, workflows under `.github/workflows`, and all of CLAUDE.md except "This repository's own rules". Avoid editing those workflows. Never commit `.stats.yml`, `scripts/mock-spec.json.gz` or another generator-only file, since they conflict with the next codegen push.
6. Add no comment that labels code as hand-written or generated.